A platform lead wants every engineer on her team to get the same external tools in Claude Code, but each laptop keeps its scripts in a different folder and each person has their own API key. For now she emails around a config file that everyone edits by hand.

Claude Code handles this with environment variable expansion in `.mcp.json`, the project-root file that lists MCP (Model Context Protocol) servers and is checked into version control. She commits one file with references in place of the machine-specific paths and secrets, and Claude Code fills them from each person's environment. A reference can sit in a server's `command`, `args`, `env`, `url`, or `headers` value, for example `"Authorization": "Bearer ${API_KEY}"`. One exception applies: in a remote server's `url` and `headers`, certain credential variables such as `ANTHROPIC_API_KEY` read as empty.